A Claude Console organization is for building with the Claude API, and several administrative APIs work with it from code. The Admin API manages its members, workspaces and Developer API keys. The Usage and Cost Analytics API reports its token usage and cost. The Compliance API reads its activity records, using a Console Admin API key created after the Compliance API is turned on. Console Admin API keys manage the whole organization, and only admins create them.